The CIO of a media group asks two questions at the quarterly review: is the new delegation tool catching on compared with the other Claude products, and which integrations do its users actually reach for? Elena, the analyst, has only anecdotes.

The Claude Enterprise Analytics API, available on the Enterprise plan only, answers both. Its org-wide summaries include Claude Cowork DAU, WAU, and MAU (daily, weekly, and monthly active user) counts alongside the Chat and Claude Code figures, so adoption can be compared across products. Each entry in its skill and connector rankings shows how many Claude Cowork sessions invoked it.

Elena charts the three products side by side and lists skills and connectors with their Cowork session counts. For total headcount she uses the overall active users figure rather than adding products together. Members with the unified Claude experience are reported under `Chat and Cowork unified`.